A small studio has logs of test runs for its game's dialogue generator in a custom folder layout and wants them shown in a hillclimb eval report. The developer is writing an adapter, the function that turns run data into `state.json`, and needs to know the least each test row must contain.

Each row is an `Example` in the hillclimb state schema (v2). Three fields are required: `id` (string), `prompt` (string) and `results`, shaped `{ [variant_id]: RepResult[] }`, where a `RepResult` is one repeated run. A variant's array may be empty:

```json
{
  "id": "innkeeper-greeting",
  "prompt": "Greet a traveller arriving in the rain.",
  "results": {
    "baseline": [{ "scores": { "in_character": 1 } }],
    "v1": []
  }
}
```

The fields `split`, `tags`, `meta` and `attachments` are optional. The renderer shows what is present and hides what is absent, so the studio can add them later.